An owner who sees a Google rating fall wants to know what customers are saying and what caused the drop. To show how such a question gets answered, Anthropic's small-business plugin includes a worked report about a sample business called Okonkwo Mechanical, whose rating went from 4.6 to 4.3. That report belongs to the plugin's review-reputation skill and is stored at `small-business/skills/review-reputation/reference/examples/example-report.md` in the knowledge-work-plugins repository on GitHub.